# Worked Example: What CLAUDE.md Costs in a Claude for Enterprise Session

A developer at a Claude for Enterprise customer uses Claude Code in a repository with a sizeable `CLAUDE.md`, the project instruction file that is part of Claude's context on every request. She wants to know whether she pays full price for it with each message. She does not, because Claude Code applies Anthropic's prompt caching to the file.

| Time | Event | How the file is billed |
| --- | --- | --- |
| 9:00 | First request of the session | Full input-token price |
| 9:02–9:40 | Requests every two or three minutes | Cache-read rate |
| 10:30 | First request after a 50-minute meeting | Full input-token price |
| 10:33 | Follow-up request | Cache-read rate |
| 10:36 | First request after editing the file and running `/compact` | Full input-token price |

**The steady stretch.** Requests arriving within roughly five minutes of each other hit the cache, and cache reads are billed at a much lower rate than standard input.

**The meeting.** The idle gap was long enough for the cache to expire, so the file cost full tokens once more.

**The edit.** Two mechanisms are involved. Claude Code does not reload `CLAUDE.md` from disk every turn, so her change was picked up when she ran `/compact`. Opening the file with `/memory` would also have worked, and otherwise the change would have waited for her next session. The cache is content-addressed, so any modification invalidates it.

The general pattern is full price once per session plus once after each expiring idle gap, not once per message. Her Enterprise usage dashboard shows the file almost entirely as cache-read tokens. She has no need to ration lines purely for per-message spend, though a lean file still saves context-window space and improves signal-to-noise.